platform.claude.com is the host of the current Claude Platform documentation, which covers the Claude API and its features. English pages sit under the base path `https://platform.claude.com/docs/en/`, and each page adds its own path after that base. The Pricing page, for instance, is `https://platform.claude.com/docs/en/about-claude/pricing.md`. The ending of the address matters: a docs URL on this host that ends in `.md` returns the page as Markdown.